**Why uploads to Foundry sit in memory in Ruby**

Microsoft Foundry requires requests to carry a `Content-Length`, and that requirement shapes how uploads work from Ruby. A file upload or a skill upload is kept in memory for the time it is being sent, not streamed to the service. This behavior applies when you reach Claude in Microsoft Foundry through the Anthropic Ruby SDK's `Anthropic::FoundryClient`.